**The `storedVersions` patch for Agent Sandbox types on GKE**

`storedVersions` is the status field in which each of the four Agent Sandbox resource types records the API versions its objects have been stored as. In the `v1beta1` migration for self-hosted Claude Managed Agents sandboxes, a cluster administrator runs the patch below once, after every object is stored as `v1beta1`. It changes the whole cluster. Kubernetes never makes the change by itself, and accepts it without checking how objects are stored. While a type records `v1alpha1`, GKE 1.37.2-gke.1325000 cannot update it, and the cluster refuses every new sandbox.

```sh
for type in sandboxes.agents.x-k8s.io sandboxclaims.extensions.agents.x-k8s.io sandboxtemplates.extensions.agents.x-k8s.io sandboxwarmpools.extensions.agents.x-k8s.io; do
  kubectl patch crd "$type" --subresource=status --type=merge -p '{"status":{"storedVersions":["v1beta1"]}}'
done
```